`AnthropicInvalidDataException` appears late under the Anthropic Java SDK's default settings. If the Claude API returns a response that doesn't match the expected type, the SDK raises nothing on receiving it. The exception is thrown only when code directly accesses the property that is mismatched. An application that wants the check done earlier can call `validate()` on the response or turn on `responseValidation(true)`.